Token counts and the stop reason are visible right in the terminal after a Claude Messages API call. The JSON contains `usage` with `input_tokens` and `output_tokens`, plus a `stop_reason` such as `"end_turn"`:

```json
"stop_reason": "end_turn",
"usage": { "input_tokens": 27, "output_tokens": 20 /*, ... */ }
```

Next to them are `model`, `id`, a `type` of `"message"`, a `role` of `"assistant"` and the `content` array of blocks. These fields appear because the `ant` CLI returns the whole API object from `ant messages create`, not only the reply text.